A mobile game developer kept switching windows to see whether his build had finished, then returned to Claude Code to say that it was done. He wondered whether Claude could learn of the finished build without his relaying the news.

The MCP events beta, announced on December 15, 2026, addresses this case. Claude Code can subscribe to events from Model Context Protocol (MCP) servers, and when an event arrives, Claude can act on it. A build finishing is the example Anthropic gives of such an event.

One condition matters for his setup: subscriptions work with MCP servers that offer events, so he needs a server that offers the event he cares about. The feature is also opt-in, on Pro, Max and Ultra plans, and he turns it on by starting Claude Code v2.1.345 or later in a local terminal with `CLAUDE_CODE_EXPERIMENTAL_MCP_EVENTS=1`.